Order matters when Helm deploys a Claude Enterprise MCP tunnel from images that you rebuilt with a forward proxy's certificate authority (CA) and stored in your registry: create the pull Secret first, and deploy afterward. The chart also has to be told about that Secret. Alongside the `repository` and `digest` values for your images, list it in `values.yaml` under `imagePullSecrets`.